A procurement lead at an insurer must draft requirements for choosing an AI model and wants to see what another company in the field demanded. According to Anthropic's case study, DXC Technology set its bar before picking a model, and it had five parts. DXC wanted governance by default, with every action traceable. It wanted production over pilots. It wanted a focus on the core, since 25% of an insurer's cost sits in underwriting and 75% in claims. It wanted returns measurable decision by decision, and it wanted speed to value. DXC then ran its own evaluations and benchmarks to make the call, and the case study says Claude cleared the bar in them. DXC went on to build Assure, its orchestration platform, on the Claude Platform.